Adaptive thinking is the thinking configuration to move to on Claude 4.6 and later models. An integration with the Claude API that was built on extended thinking, the mode associated with the `budget_tokens` parameter, should switch to adaptive thinking when it migrates from an earlier generation. After the switch, effort is the control for thinking depth, meaning how deeply Claude thinks.